**`400`, `403`, `503`: a diagnostic list for environment variable credentials**

These three status codes point to different parts of a self-hosted Claude Managed Agents deployment that uses environment variable credentials (secrets that sandboxes see only as placeholders):

* `400` comes from the server. The credential request broke one of the server's own rules, and the error names the field.
* `403` comes from the egress gateway, the proxy in front of the sandboxes. The requested host isn't on the allowed list.
* `503` on every request, on Kubernetes, probably means that the cluster's network rewrites pod addresses.